The first draft of a sync script at a regional airline tries to do everything in code: define a reporting category called `cost_code`, then stamp each claude.ai project with a route group's code. The developer can't find where the category is supposed to come from.

The script is using project tags, a beta feature of Claude Enterprise, and two things must be in place before it tags anything through the Admin API. The organization needs access to project tags. It also needs a tag key, the category such as `cost_code`, and a person creates that in claude.ai. An organization owner does it on the tags page, https://claude.ai/admin-settings/tags, under **Organization settings**. In claude.ai, a tag key is called a tag. Once the owner has created it, the airline's script looks the key up and sets each project's value.